A developer building a recipe-planning app keeps a handwritten list of Claude model names copied from old blog posts, and she can no longer tell which ones are still recommended. The Claude Model Catalog for the Claude API lists 18 current recommended models in five families, and all 18 have Active status:

- Claude Fable: 5.2, 5.1 and 5
- Claude Mythos: 5.2, 5.1 and 5 (verified organizations only)
- Claude Opus: 5.6, 5.5, 5, 4.8, 4.7 and 4.6
- Claude Sonnet: 5.6, 5.5, 5 and 4.6
- Claude Haiku: 5.5 and 4.5

She can replace her list with these. For live data in place of a cached table, the Models API lists models directly. With a Python SDK `client`, iterating the result paginates automatically:

```python
for m in client.models.list():
    print(m.id, m.display_name)
```